Cleaning up `tools` after an async job has ended can break a Claude Messages API conversation. As long as the job's running result remains in `messages`, every request must still define the custom tool behind it. A request without the definition is rejected even if it sends no new result, and the error's path then points back to the old running result. Deleting only the call's late result doesn't solve it; putting the definition back does. The 400 error reads, in part, `only when the call's tool is a custom tool that the request defines`.